"The keys are already masked, so I'll drop the whole file in the team channel," writes an engineer on a farm-equipment marketplace. The file came from debugging the marketplace's Claude Platform setup:

```bash
TF_LOG_PROVIDER=DEBUG terraform apply 2> provider.log
```

The masking is real but partial. When the Anthropic Terraform provider (`anthropics/anthropic`) logs API requests and responses, it redacts two things: its own credentials, and every field that the schema marks as sensitive. A secret can still appear in other places. It might sit in a different field, for instance a token that someone pasted into ordinary text, or it might turn up in an error message.

The engineer should read through `provider.log`, look for any secrets that the configuration uses, and remove what turns up before posting the file.